An engineer maintaining a warehouse-robot scheduling agent is used to configuring every container through environment variables. To keep things uniform, she starts moving ordinary server options out of the YAML configuration and into `.env`.

In the Docker Compose stack of self-hosted Claude Managed Agents, that habit can cause an outage. A setting that belongs in the settings file, `compose.config.yaml`, shouldn't be set through a variable unless Anthropic's documentation says to do so. If the file depends on that setting, `docker compose up` can fail and leave the server down.

She puts those options back in `compose.config.yaml`. To apply edits there, she runs `docker compose restart cma-server` and checks that `docker compose ps cma-server` shows `healthy`. Credentials remain outside the file: the server reads them from environment variables or from the identity that the cloud attaches to the host.